After an administrator named Kofi rolled out the company's startup script for Claude Code remotely, a data scientist sent him a screenshot of an approval screen that listed the new setting and asked whether something had gone wrong.

The listing is expected. Kofi used `processWrapper`, the top-level settings key (Claude Code v2.1.210 or later) that holds the path of a corporate launcher, the script through which Claude Code starts its own processes:

```json
{
  "processWrapper": "/opt/corp/launcher"
}
```

Because `processWrapper` is a named setting, an organization that delivers it through remote managed settings sees it listed on Claude Code's security approval dialog. It appears there alongside the other settings that run administrator-supplied executables. Kofi can mention the entry in his rollout announcement so that colleagues recognize it when the dialog appears.